**The `project_id` filter on List User Activity**

A `project_id` filter on the Claude API's List User Activity endpoint, available on the Claude Enterprise plan, limits each member's row to their claude.ai chat activity in that project. It cannot be combined with `group_by[]` or with an `rbac_group_id` filter. On rows filtered this way, every count in `chat_cowork_unified_metrics.sessions` is 0, because sessions are not measured per project.

```http
GET /v1/organizations/analytics/users?filter[]=project_id:claude_proj_...
```